**Showing Claude where things live in a project**

Claude can learn a project's layout from a CLAUDE.md file in two ways. A directory tree annotated line by line shows what each folder is for:

```
<root>/
  <dir>/    # <purpose>
  <dir>/    # <purpose>
```

Individual files that matter get their own list, where every path is paired with what it does:

```markdown
- `<path>` - <purpose>
```

In the templates of the claude-md-improver skill, from the claude-md-management plugin in Anthropic's claude-plugins-official repository, the tree goes under the heading Architecture and the list of paths goes under Key Files.